**`${CLAUDE_PLUGIN_ROOT}` and early validation as best practices**

`${CLAUDE_PLUGIN_ROOT}` is an environment variable in Claude Code plugin commands that resolves to the plugin directory's absolute path. The first best practice in the plugin-dev plugin's command-development reference (anthropics/claude-plugins-official) is to use it for all plugin-internal paths: scripts, templates, configuration and resources. The second best practice, validating inputs early, has three parts: check required arguments, verify file existence and validate argument formats.

```markdown
!`node ${CLAUDE_PLUGIN_ROOT}/scripts/lint.js $1`
Template: @${CLAUDE_PLUGIN_ROOT}/templates/review-report.md
```